A client of a self-hosted Claude Managed Agents server may find tool results still going through while its new sessions, messages and tool confirmations fail with `400`. That pattern matches a paused agent, and the error's `error.details.error_code` reads `agent_paused`. Starting a coordinator session fails the same way if the coordinator lists that agent as a subagent. The acceptance of tool results doesn't extend to a request that includes an interrupt as well.